**Opening a database connection before the work and tidying up afterward**

An analytics engineer named Wei keeps a sticky note on her monitor: prepare the database connection before the query helper runs, clean up later. She forgets the second half about once a week.

Her query helper is `db-agent`, a Claude Code subagent, meaning a specialized assistant that Claude delegates tasks to. Hooks in `settings.json` can run both of her scripts on subagent lifecycle events:

```json
{
  "hooks": {
    "SubagentStart": [
      {
        "matcher": "db-agent",
        "hooks": [
          { "type": "command", "command": "./scripts/setup-db-connection.sh" }
        ]
      }
    ],
    "SubagentStop": [
      {
        "hooks": [
          { "type": "command", "command": "./scripts/cleanup-db-connection.sh" }
        ]
      }
    ]
  }
}
```

The `SubagentStart` entry has a matcher on the agent's name, so the setup script runs only when `db-agent` starts. The `SubagentStop` entry has no matcher, so the cleanup script runs when subagents stop and isn't limited to `db-agent`. The `web-fetch` subagent is an exception to how these hooks work.